**The `anthropic.messages.create` span**

`anthropic.messages.create` is the name of the OpenTelemetry span that the Anthropic SDK emits for a message creation call. Register a tracer provider (the object that creates spans and passes them to an exporter) with a console exporter, run the Python call below, and the console shows one such span.

```python
message = client.messages.create(
    model="claude-opus-5-6",
    max_tokens=1024,
    messages=[{"role": "user", "content": "Hello, Claude"}],
)
```

Console printing lets you see spans before you have connected an observability platform. To deliver them to the platform, replace the console exporter with an OTLP exporter pointed at it.